A developer building an internal dashboard for a property management firm notices that a plugin deleted last month still appears in the list for the maintenance team's Claude setup in Slack. She wonders whether she must filter it out before saving changes.

She doesn't have to. In the Claude Tag API, a beta limited to Claude Enterprise organizations, a Claude Tag Bundle gives Claude tools in attached Slack channels and workspaces. Both reading and updating a Bundle's plugins return this shape:

```json
{
  "type": "bundle_plugins",
  "bundle_id": "capp_011CZkZjLP1cWxj5EtMmdgbq",
  "plugin_ids": ["plugin_01Hq3vX8kZcN2mB7pR4tY9wL"]
}
```

The `plugin_ids` array can hold plugins that don't load, deleted ones among them, so her dashboard shouldn't label every entry as active. An update is allowed to include those non-loading entries when it sends the list back.